A `500` comes back while a real-estate listing writer is renewing one agency's Claude credentials. Its usual retry helper would sleep for a minute and try up to five times.

That helper doesn't suit a refresh in Linked billing on Claude Platform OAuth (beta). After a `5xx` that isn't a `503` refusal (one with `retry-after` and top-level `"type": "error"`), or a network drop after the request went out, the refresh might have worked and replaced the refresh token. The app sends it once more, immediately. `auth.claude.com` must receive that second request within 30 seconds of replacing the token. The app can't see that moment, so it counts from when the first request was sent and leaves time for arrival.

If new tokens come back, it stores and uses only those. With any other response, no answer, or no time left to send, it retires the token and links the agency again.